**Production cache-read share, August 2026**

Cache-read share, the fraction of input tokens served from the prompt cache, had a median of 84.2% and an upper quartile of 91.7% among agent loops in aggregated first-party Claude API usage for the 14 days ending August 23, 2026. An organization-day qualified if its requests carried tool definitions and tool results, averaged 9 or more prior tool calls, used caching, and numbered at least 10. The top decile reached 95.9% or more for coding and 94.2% to 94.8% for support, research, data and other agents.